Not every status other than success signals a fault when you test a Claude Enterprise MCP tunnel (release 3.0.0 or later, if it's a research preview tunnel). Before the member running the test has signed in to the connector, a `401` from your MCP server is the normal result. Two outcomes do call for tracing where the request failed: the test tool call is missing from the proxy's log, or it shows up with a status other than `200` or `202`. All of this is read from `request completed` lines in the `mcp-proxy` log.